Which code execution version made a tool request, and which code execution call it came from, can both be read off the request itself. With programmatic tool calling on the Claude API (Claude's code invoking tools, version `code_execution_20260120` or later), the `tool_use` block has an `id` like `toolu_abc123`, a `name` and an `input`. Beside them is an object with the version in `type` and a `srvtoolu_...` ID in `tool_id`, for example `{"type": "code_execution_20260120", "tool_id": "srvtoolu_xyz789"}`. That object is `caller`.